**Q: Our traffic capture filters out summarization calls as noise. Does `prefix_diff.py` lose anything?**

It loses three checks. `prefix_diff.py` compares captured Claude API requests, and when the capture includes the on-demand compaction request itself (beta `compact-2026-09-04`), the script additionally does the following:

- It checks that request's `system` and `tools` against the conversation's.
- It compares the `system` and `tools` of the adopting request (the first to start with the `compaction` block) against the compaction request.
- It checks that the range dropped from the history is the set of messages that the compaction request carried.

Those checks cover mistakes that can invalidate the kept turns' thinking, so adjust the filter to let compaction requests through.